**Q: I noticed the dark colors appear twice in the small-business plugin's artifact CSS. Those two blocks hold identical values, right?**

Right. The artifact style guide in Anthropic's small-business plugin supplies its dark palette in two places with the same values. Here they are, shortened to two tokens each:

```css
@media (prefers-color-scheme: dark) {
  :root:not([data-theme="light"]) {
    --ink: #EDEAE2;
    --paper: #14201C;
  }
}

:root[data-theme="dark"] {
  --ink: #EDEAE2;
  --paper: #14201C;
}
```

The selectors are what differ. The first block sits inside the `prefers-color-scheme: dark` media query and targets the root element unless it carries `data-theme="light"`. The second rule is outside any media query and targets a root element with `data-theme="dark"`. Both override the same color tokens from the house default palette.